A product manager drafts specs in Cowork in the morning, runs cloud sessions in the afternoon, and sometimes opens Claude Code in a terminal. She saved her spec-writing instructions in `~/.claude/skills/` on her laptop, and they show up in the terminal but are missing from the other two places.

That folder is Claude Code's personal location for skills, which are sets of instructions in a `SKILL.md` file that Claude uses when relevant. Personal skills cover all projects on one machine but don't load in Cowork or cloud sessions. The skills that reach all three places are the ones enabled for her claude.ai account. Those load in Cowork sessions, in cloud sessions, and in Claude Code terminal sessions where she signs in with that same account. She should enable the skill for her account and make sure that the terminal is signed in with it.